Tomás owns an online tea shop and has never written test code. He would like to know that customers can still pay after a redesign, and he fears that automating a browser means learning a list of commands first.

Microsoft's Playwright plugin, a browser automation and end-to-end testing MCP server in the Claude marketplace, is used through ordinary language. A person asks Claude to perform a browser task, and Claude uses the appropriate browser automation tools to complete it. The marketplace listing suggests prompts such as these:

- "Navigate to example.com and take a screenshot"
- "Click the Submit button and wait for the confirmation message"
- "Run an end-to-end test that verifies the checkout flow works correctly"

The third prompt fits Tomás's worry directly. He states the outcome he wants verified, and the choice of tools is left to Claude.